Email Marketing for GoHighLevel, a plugin in the Claude marketplace on claude.com, falls under a single MakeBox plan, according to its listing. The listing's wording is: "One MakeBox plan covers all the tools and all MakeBox plugins for GoHighLevel." By that statement, the plan is not limited to this one plugin or to its email campaign features.